A byte order mark makes a Safety Case response file invalid, and Windows PowerShell 5.1 adds one. In Enterprise Frontier Safeguards (beta), the response file is the JSON that reports your team's findings on a Safety Case, an investigation request from Anthropic. Anthropic treats a file with the mark as no response at all, so the Safety Case can remain `open`. Overwrite it with plain JSON that has no byte order mark, and do so before the Safety Case closes.